On Monday a regional sales director asked for a simple breakdown of last quarter's orders. By Thursday it still had not arrived, because the three people who can write the query are working through a queue.

Anthropic's case study on Snowflake describes this as the problem Snowflake set out to solve with AI. Enterprises collect massive amounts of data, but extracting insights often requires specialized expertise in SQL, the database query language, along with complex technical workflows. Data teams may spend days writing queries for basic analytics requests, so backlogs mount and business users wait. Snowflake's answer was to integrate AI capabilities into its platform to allow natural language data exploration, while helping customers maintain the security and governance standards they require. It integrated Claude into Cortex Analyst, which converts natural language queries to SQL.